Respond to a tool call as soon as its event shows up, without waiting for the session to go idle. This rule applies in Claude Managed Agents (beta) when workflow runs are open or the session has async tools, because the session can stay `running` the whole time the call is pending. If your sandbox is self-hosted, the thing being waited for may be your sandbox's tool result, and the event involved is `agent.tool_use`.